**I run several connectors in Claude. If I add Function Health, could my lab results leak over to one of the others in the same chat?**

Claude has a safeguard for that situation. In conversations where Function data is being discussed, Claude requires you to consent to each integration. The purpose is to protect sensitive health data from being shared inadvertently with your other integrated connectors. So if you are talking through your Function lab results and another connector comes into the conversation, expect to give consent for that integration. The Function Health connector, which lets Function members view lab results, ask health questions, and get nutrition plans, is available to Claude Pro, Max, and Ultra users in the United States.